A variant can lead on one metric and still lose overall, and a reader of a Claude eval hill-climb needs to know which edit caused that. Take this explanation: "v4 has the best recall, but v3's prompt tightening traded a little recall for precision and nets the higher overall score". It names the change, the trade it made and the outcome. The `/claude-api hillclimb` loop asks for reasoning of this kind, stated through the changes made, in the model-written paragraph of `narrative.md`.